Tomás, a consultant writing a handover report for a client, needs to describe how the client's stored OAuth logins identify themselves when they renew an access token. He expects to find detailed settings for each method and wonders which fields he can pull out.

In the Anthropic Terraform provider (public beta), the `anthropic_beta_vault_credentials` data source lists a vault's credentials and describes token renewal under `items.auth.mcp_oauth.refresh`. Its `token_endpoint_auth` attribute has three nested schemas: `client_secret_basic`, `client_secret_post` and `none`. The schema documentation lists no attributes under any of the three, so Tomás has no documented field to read inside them.

The renewal details that are documented sit one level up, directly in `refresh`. There he finds the read-only strings `client_id`, `resource`, `scope` and `token_endpoint`, the last of which is marked Sensitive. His report draws on those four fields.